The operational sequence on the Android Lifecycle Workflow page of the Zoom plugin for Claude is a numbered list of six steps for apps built on the Zoom Video SDK. Its second step is "Initialize SDK and register core listeners." That step falls after the app has obtained a token from its backend and before it joins the session. The page belongs to the plugin's Video SDK skill, in the partner-built folder of Anthropic's knowledge-work-plugins repository on GitHub.